**Q: My Python script prints whatever text Claude returns and never looks at anything else. A coworker says that's fragile. What's missing?**

A check of `stop_reason`, the Claude Messages API field that explains why generation ended. Claude may have called a tool, run out of room, paused or declined, and each case deserves a branch. With the Anthropic Python SDK:

```python
def handle_response(response):
    match response.stop_reason:
        case "tool_use":
            return handle_tool_use(response)
        case "max_tokens":
            return handle_truncation(response)
        case "model_context_window_exceeded":
            return handle_context_limit(response)
        case "pause_turn":
            return handle_pause(response)
        case "refusal":
            return handle_refusal(response)
        case _:
            return next(
                (block.text for block in response.content if block.type == "text"),
                "",
            )
```

You write the `handle_*` functions. The default covers `end_turn` and treats every unlisted value as complete, so add `schema_enforcement_failed` if you use structured outputs or strict tools. Requests that enable Resumable Messages (beta) follow that feature's own steps for the five named values.